**I'm new to this plugin. What exactly counts as a "revision mismatch" when Claude puts together a supplier quote request?**

In the Claude for Manufacturing plugin, the `supplier-quote-request` skill compares two records of a part's drawing revision. One is the revision held in the plant's document library. The other is the revision on the item master, the part's record in the ERP system. The rule is that these two must match, and the skill instructs Claude to stop when they disagree. For example, if the library holds drawing 4471-B at Rev C while the item master says Rev B, the package is not to be assembled. This is the first of the skill's two hard stops, meaning conditions that block the work rather than produce a warning.